**Reference card: Claude Tag Bundle restrictions in priority order**

Five conditions limit what a Claude organization can add to a Bundle through the Claude Tag API (beta, Claude Enterprise only). Read the list from the top and stop at the first entry that describes your organization, since that entry alone sets the response. "Add" and "remove only" describe what a repository or plugin replacement does.

1. **Restricted compliance configuration**, such as zero data retention. Add: `403` `compliance_configuration_restricted`. Remove only: that same error, which every `POST` receives.
2. **A customer-managed encryption key (CMEK) in use.** Add: `403` `compliance_configuration_restricted`, `400` `cmek_operation_unsupported`, or `400` `cmek_not_ruled_out`. Remove only: a `403` is possible.
3. **Approved for CMEK, or a setup where Anthropic cannot exclude such a key.** Add: `400` `cmek_not_ruled_out`. Remove only: allowed.
4. **Data stored outside the US.** Add: `503` each time, so a retry loop gains nothing. Remove only: allowed.
5. **Not enabled for Claude's cloud sessions.** Add: might return `403` `remote_sessions_not_enabled`. Remove only: allowed.

Two examples show how the order works. An organization with zero data retention that also stores data outside the US falls under entry 1, so even shortening its plugin list returns `403`. An organization that is approved for CMEK and isn't enabled for cloud sessions falls under entry 3, so its additions return `cmek_not_ruled_out` and not `remote_sessions_not_enabled`.

If you aren't sure which entry fits, your Anthropic account team can say what your organization is able to change.